**The result of `provisionUserWithMeeting` in the Zoom plugin**

`provisionUserWithMeeting`, the example in the Zoom plugin (Anthropic's knowledge-work-plugins repository) that creates a Zoom user and a meeting, reports its outcome in a `success` field. On success it returns `success: true` with a `user` object and a `meeting` object. On failure it returns `success: false` with the error message. A commented-out line in the catch block notes that the user can optionally be deleted if it was created but the meeting failed:

```javascript
// Cleanup: If user was created but meeting failed, optionally delete user
// await deleteUser(user.id, accessToken);

return {
  success: false,
  error: error.message
};
```